Under `<workdir>/skills/<name>/`, a self-hosted sandbox for Claude Managed Agents (beta) holds the agent's downloaded skills, where `<workdir>` is the worker's working directory and `<name>` identifies the skill. Some skills ship executables that the agent launches directly. During extraction, the `ant` CLI worker and the SDK workers keep the executable permissions that the skill bundle records. Downloading skills by your own means shifts that step to you: you must set the executable permissions on those files yourself.